# Worked example: a desktop testing agent on three platforms moves to Claude Fable 5.2

An agent that clicks through a desktop application to test it runs on Claude Fable 5.1. It declares the `computer_20251124` tool with the `computer-use-2025-11-24` beta header, and it is deployed on the Claude API, Microsoft Foundry, and Amazon Bedrock. Here is what the move to Claude Fable 5.2 means for each part.

**Thinking and tool choice.** No work is needed. Always-on adaptive thinking and the lack of forced tool use are not changes for code coming from Claude Fable 5.1, and the same holds for Claude Mythos 5.1, Claude Opus 5.6, and Claude Opus 5.5. Code from Claude Fable 5 or Claude Mythos 5 would be affected by the forced tool use rule alone, and code from Claude Opus 5 or an older Claude Opus model by both.

**Claude API and Microsoft Foundry.** The tool declaration fails here with a 400 `invalid_request_error`, for Claude Fable 5.2 and Claude Mythos 5.2 alike. The replacement is the `computer_toolset_20260801` toolset. Because Claude Fable 5.1 accepts both forms, the team can adopt the toolset before switching models.

**Amazon Bedrock.** This is the one platform where both 5.2 models keep accepting `computer_20251124`. An InvokeModel API request includes this in its body:

```json
{
  "anthropic_beta": ["computer-use-2025-11-24"]
}
```

**Fast mode.** The team asks where it can try fast mode. For Claude Fable 5.2, Messages API requests can use it on the Claude API, Claude Models on Google Cloud (Anthropic managed and Google managed), and Claude in Microsoft Foundry. The Foundry offering covers deployments hosted on Anthropic and uses a separate model ID, `claude-fable-5-2-fast`. Amazon Bedrock isn't on that list. Claude Mythos 5.2 has fast mode in Messages API requests too.